**Q: I put my MCP Registry TXT record at `_mcp-auth.example.com`, the way I'd set up DKIM, and login fails with a vague signature error. Bad key?**

The placement alone will cause that. DNS authentication, a domain-based method for the official MCP Registry (in preview), relies on a DNS TXT record generated from a public/private key pair. That record must sit on the apex of your domain, `example.com` itself, as SPF records do. Under a DKIM-style selector such as `_mcp-auth.example.com` or `_mcp-registry.example.com`, the registry doesn't see it, and authentication fails with a generic signature error.

Move the record to the apex in this form:

```text
example.com. IN TXT "v=MCPv1; k=ed25519; p=${PUBLIC_KEY}"
```

`${PUBLIC_KEY}` stands for your public key. For an ECDSA P-384 key, use `k=ecdsap384` in place of `k=ed25519`.